Code that merely runs before login is not automatically worth listing for security review, and neither is intricate code buried deep in an established session. A path is listed when it sits ahead of any of the authentication, interaction or protocol-state boundaries and is also sensitive, complex, or both, with recorded evidence behind each criterion instead of a reviewer's impression. That is the admission rule for the inventory built by the Early Reachability Audit, the second stage of attack-surface analysis in the Claude Security plugin that Anthropic publishes for Claude Code.